Reference documentation for 18 SumUp integration types, among them server SDKs, terminal solutions and online options, comes bundled in one Claude plugin. Live access to the SumUp API is handled through a connection to SumUp's Model Context Protocol (MCP) server. Both the documentation and the server connection are features of the SumUp plugin, listed in the Claude plugin marketplace on claude.com.